`@Claude !restart` is a Claude Tag command that makes Claude continue a thread from a fresh session with the organization's current configuration. After a Google Cloud identity is connected, it serves as the fallback for threads that were already running. First ask Claude in that thread to use Google Cloud, and send the command there only if Claude still can't. New threads pick up the connection on their own.